The operations manager of a small ticketing business approves the software her staff add to their work tools. One employee wants an add-on for asking about the company's database in everyday words, and her first question is whether anyone has checked who made it.

The add-on is the Spanner plugin in the Claude Marketplace, which connects to and interacts with Spanner data using natural language. Its listing at https://claude.com/marketplace/plugins/spanner has a field called Developer tier, and the value shown there is Verified.

The listing explains the label this way: "Verified plugins come from developers whose identity Anthropic has verified." The statement concerns the developer's identity, which is what the manager asked about. She can record that the Spanner plugin holds the Verified tier, and she can follow the "Learn more" text beside the explanation for further detail.